**I've administered plenty of SaaS tools. What's the permissions model in Claude Enterprise, and can I give one team a feature without giving it to everybody?**

Claude Enterprise uses role-based access with two layers. The first is the member role. Primary Owner, Owner, Admin, and User are the roles that set each member's baseline permissions.

The second layer answers your team question. On Enterprise plans, you can assign custom roles to groups, and those custom roles control feature access group by group. So the four standard roles determine what a person can do at baseline, while custom roles on groups determine which features each group can reach. Assigning admin roles is part of the pre-launch checklist.